# Worked Example: Moving One Deal with Anthropic's Sales Plugin

A seller has an open opportunity with Acme Corp and uses version 2.0 of the Sales plugin from anthropics/knowledge-work-plugins.

**Diagnose.** The seller starts with `deal-review`, a deep-dive on one opportunity that returns a health score, risks, qualification gaps and next actions. `deal-advance-gap` then lists what is missing to reach the next stage and to close, with owners and dates.

**Check the people.** `account-context` pulls CRM data, email, docs, transcripts and team chat into one brief. `stakeholder-map` lays out roles, influence, sentiment, who's missing and the best way in. If a new contact needs approaching, `account-research` covers that person and `draft-outreach` writes a personalized email.

**Answer resistance.** The buyer raises an objection and names a rival. `handle-objection` supplies responses and proof points from the seller's own history. `competitive-intelligence` gives the play against the named competitor, and it also offers win/loss patterns and battlecards across the book.

**Plan the close.** `close-plan` writes the business case and mutual action plan: why buy, why now and the dated path to signature. `create-an-asset` builds a customer deck, one-pager or leave-behind from account data, with no made-up numbers. In version 2.0 it does this rather than building landing pages or interactive demos.

**Record and forecast.** `update-opportunity` changes the stage, close date, next steps, amount or forecast category, showing a before and after. `deal-slip-scenario` models the effect on the seller's number if the deal slips, shrinks or is lost. `forecast` writes a commit, best-case and pipeline narrative, which replaced its earlier best, likely and worst scenarios.